**Questions and answers on the breakdown-diagnosis skill**

*Where does the skill live?*
It belongs to Claude for Manufacturing, an Anthropic plugin kept in the GitHub repository anthropics/claude-plugins-official. The plugin is a reference implementation and is not actively maintained or monitored.

*What problem does it address?*
Its reference file says that a technician at a stopped machine has five kinds of evidence within reach but no time to put any of them together. Assembling them is the skill's job.

*Why focus on diagnosis rather than repair?*
According to the reference, diagnosis, or working out what is actually wrong, is usually the largest component of MTTR (mean time to repair), larger than the repair itself. The plant is not producing during any minute spent on it.

*Which evidence counts most?*
In order of value, the five are free-text close-out notes, the sensor window, maintenance history, photos, and the manufacturer's manual. The reference remarks that this is not the order anyone expects. Close-out notes are what technicians write in prose when closing a work order; the sensor window is logged machine data from before the failure.

*Are particular words in a note worth watching for?*
Yes. The reference singles out "again" as the highest-signal word in a close-out note, as in *"Bearing was hot, replaced, coupling was misaligned again."* It also lists "still," "same as last time," "temporary fix," and "needs proper repair when we have time." All of them signal that the technician regards the fault as unresolved.

*Can the skill run on a machine without sensors?*
It can, and the reference regards that case as the normal one rather than a degraded one, because most assets in most plants are not instrumented. Claude is told to use the remaining four kinds of evidence and to say plainly that sensor evidence was unavailable.